**API guidance that no longer fills the context**

Ben is adding a summarizing feature to his recipe app by calling Claude from his backend. Months ago, getting Claude Code's built-in help for that job swallowed so much of the conversation's room that he resorted to pasting in small reference snippets by hand.

The help he was avoiding is the built-in `claude-api` skill, and its cost dropped sharply in Claude Code 2.1.234 (August 17, 2026). That release reduced the context cost of loading the skill from ~200k+ tokens to ~25k. It did so by loading the skill's reference docs on demand.

Ben can run `claude --version`, and on 2.1.234 or later let the `claude-api` skill load in place of his pasted snippets. The ~25k figure is the cost of loading the skill, with reference docs brought in as they are needed.